launch-watcher is a scheduled agent in the Product Counsel Plugin from Anthropic's claude-for-legal repository. It runs daily by default and watches the launch tracker (Jira/Linear) for upcoming launches that likely need legal review. It filters tickets with launch dates in the next 30 days according to the calibration table, the plugin's record of what the company blocks. The plugin's commands run when a user invokes them, whereas launch-watcher runs on a schedule.